A warehouse supervisor asks for a Claude login email from the browser on the loading-bay computer, then opens the message on his phone. He taps the link and sees a code where he expected his chats.

This is how Claude's "Continue with email" login behaves across two devices. The email still shows a "Sign in with Claude.ai" link, but clicking it on a device other than the one that requested the email generates a verification code. He should enter that code on the original device, the loading-bay computer, to authenticate there.

Had he opened the email and clicked the link on that same computer, no code would have been involved. Claude would have redirected him automatically to his logged-in account.